Hours of accrued runtime on a Claude Managed Agents (beta) thread can trace back to a single MCP call. The thread doesn't leave `running` while that call is in progress on the MCP server, and runtime builds up accordingly. The kind of call responsible is an MCP Task, available in sessions with async tools, which is allowed to last longer than an MCP tool's usual time limit.